**Q: I'm a new clinic student and I'm honestly pretty good at remembering my own dates. Why does Anthropic's legal-clinic plugin bother with a shared deadline tracker?**

A: The `deadlines` skill in the claude-for-legal legal-clinic plugin gives its reason directly: "A clinic's biggest operational risk is a missed deadline." It ties that risk to how clinics are staffed. Students carry multiple cases, work part-time and turn over every semester. A deadline kept only in one student's head can fail in three ways that the skill names: it gets dropped at handoff, it gets forgotten during finals week, or it gets missed when a student unexpectedly withdraws from the clinic. Two of those happen however good your memory is, since you are no longer the person on the case. The skill therefore acts as the clinic's central operational record.